Lesson times at a kitesurfing school depend on conditions, and the booking bot registers several Java classes that Claude may call. Its developer wants the client library to stop vetting just the weather class, but searching the messages package turns up no switch for it.

The Anthropic Java SDK keeps that switch, `JsonSchemaLocalValidation`, in `com.anthropic.core`. It is passed per tool, as the second argument of `addTool()`, and the builder must be the beta one from `com.anthropic.models.beta.messages`:

```java
import com.anthropic.core.JsonSchemaLocalValidation;
import com.anthropic.models.beta.messages.MessageCreateParams;
import com.anthropic.models.messages.Model;

MessageCreateParams.Builder createParamsBuilder = MessageCreateParams.builder()
    .model(Model.CLAUDE_OPUS_5_6)
    .maxTokens(2048)
    .addTool(GetWeather.class, JsonSchemaLocalValidation.NO)
    .addUserMessage("What's the temperature in New York?");
```

`GetWeather` is the developer's own tool class. With `NO`, the SDK skips its check of the JSON schema derived from that class and leaves validation of this tool to the Claude API.